**Enterprise Grid channels: two cautions about removal**

A Slack channel shared across an Enterprise Grid behaves differently on removal from Claude Tag in two respects. Its memory and other data can remain afterward. Also, checking a workspace's inherited `enabled` setting with List Slack Workspaces doesn't establish that Claude will stay off. If Claude must stay off, keep the channel in Claude Tag and limit Claude in it. These cautions apply to the Claude Tag API, which is in beta for Claude Enterprise organizations only.